You can have Claude work out the settings of a Claude Code cloud environment instead of filling them in by hand. When the environment already exists and is personal to your account, describe the problem to Claude inside a cloud session running in it, with a message like "The build can't reach our package registry. Update this environment so it can." When you're creating an environment, open the **New environment** dialog, choose the button labeled **Set up with Claude**, and send the message that comes prefilled.